With a demo an hour away, a team lead named Owen wonders whether he can still test his document assistant in full. Timings from the Claude Cookbook guide "Retrieval augmented generation" (July 2, 2024) help him plan, because it measures two things separately. In the recorded Level 3 run (summary indexing plus re-ranking with Claude), the retrieval evaluation of 100 questions took about 1 minute 29 seconds, roughly one question per second. The end-to-end evaluation, which grades generated answers, was far slower at about 5 to 6.5 seconds per question. That run used Claude 3 Haiku for generation and Claude 3.5 Sonnet as judge. A full run may hit rate limits depending on usage tier, and Owen can skip the full end-to-end evaluation if he needs to conserve tokens.